Client type, for an OAuth app that supports signing in with Claude (beta), follows from one question: does the app have a back end, meaning a server that you run? If it does, the app is a confidential client, and the back end authenticates it. A desktop, mobile, or CLI app without a back end is a public client, which sends no credential and skips client authentication setup. Browser-only apps are a special case: they add a back end and become confidential clients.